**Is `compartment_id` the value used to validate a customer-managed key?**

Whether key validation needs a value of its own depends on the platform. An organization outside Claude Platform on AWS that sets up a customer-managed encryption key (CMEK) for a Claude API Workspace has a required key configuration containing a validation value apart from `compartment_id`, the Workspace's encryption compartment identifier. Only on Claude Platform on AWS is that additional value absent, with the Workspace's own `compartment_id` serving for validation. The required key configuration is laid out in the CMEK integration guide.